Sometimes only one part of a practice profile, the saved configuration of Anthropic's employment-legal plugin, needs to be revisited, and repeating the entire setup interview would be unnecessary. The plugin covers this case by letting the user name the part to be asked about again:

```
/employment-legal:cold-start-interview --redo <section>
```

This command belongs to the `cold-start-interview` skill in the claude-for-legal GitHub repository, and it differs from plain `--redo`, which runs a full re-interview.